An economist who writes a morning briefing wants a single view of the economy and interest rates. At present she gathers indicators from one place, curves from another and spreads from a third.

The LSEG Financial Analytics Plugin, a partner-built plugin in Anthropic's `anthropics/financial-services` repository, gathers them with `/macro-rates`. That command builds a macro and rates dashboard with economic indicators, yield curves and swap spreads, using LSEG data. The names of the command and its skill differ slightly: she types `/macro-rates`, and the skill with the domain knowledge is `macro-rates-monitor`. It covers macro indicators, yield curve shapes, real rates and financial conditions. Because each command in the plugin orchestrates 4-5 tools into a cohesive analysis, she doesn't call the tools one at a time. Access requires valid LSEG MCP Server credentials and the relevant data entitlements.